# Migration Note: Moving a Multilingual Claude Help Desk to Amazon Bedrock or Microsoft Foundry

**Current state.** One customer support chatbot answers German, Arabic and Indonesian customers through the Messages API on the Claude API. The team plans to move it to Amazon Bedrock or Microsoft Foundry and needs to know what happens to language coverage.

**What carries over**

- *Availability.* On Amazon Bedrock, Amazon Bedrock (bedrock-runtime), Microsoft Foundry and Claude Models on Google Cloud (Google managed), all models have multilingual support through the Messages API. Both candidate platforms belong to this group.
- *Configuration.* The Messages API has multilingual support always on, so the migration plan needs no task for turning it on.
- *Architecture.* There is no need to split the bot by language, since one chatbot built on Claude can serve customers in many languages.
- *Language instruction.* The target language stays stated explicitly in the system prompt, which is the recommended practice for production applications.

**What to watch**

For those four platforms, multilingual availability is listed for the Messages API alone. Managed Agents does not appear there. The help desk uses only the Messages API today, but any later plan to rebuild it on Managed Agents should take this into account before the platform is chosen.

**Acceptance test**

Before cutover, the team writes down its success criteria for a good support answer and applies general evaluation methods to measure output quality in every language the bot supports. German, Arabic and Indonesian are scored separately, because performance varies by language and a combined average could hide a weak result in one of them.